**One conversation open in two places**

Two open copies of the same Claude Code conversation can't see each other's work. This situation arises when a conversation is still open in the desktop app, or in one terminal, and someone resumes it in another terminal. Release 2.1.354 (December 21, 2026) addressed it by adding a notice that shows on resuming such a conversation in a terminal.